# The credential helper token check in SSH remote sessions

Claude Desktop's token check runs before each turn that the user starts when a credential helper supplies the token. In cases such as the following it doesn't apply, and the Claude Code engine on the host keeps its token until the provider or gateway refuses it:

- `inferenceCredentialHelperTtlSec` is 120 seconds or less. Keep it above 120.
- Claude Desktop restarted, after a quit or for an update, since the engine started. Start the long turn in a new session.
- Claude starts the turn itself. Allow for the time from the user's last message to the end of the last such turn.